**Server-side summary or client-side clearing?**

Two questions separate the options for trimming a long Claude conversation: where the work happens and how much it affects. If the whole conversation is summarized automatically on the server as the context window limit approaches, the feature is compaction. If particular tool results are cleared on the client, the feature is context editing. Each of them works alongside the Claude API's memory tool, which lets Claude save information in files and read it back on demand.